**Q: I've been assuming `incident-investigator` in the Rootly plugin for Claude just produces the first quick response brief on an incident. Correct?**

Not quite: its work goes beyond the initial response brief. The Rootly plugin's marketplace listing describes `incident-investigator` as a deep production-incident investigator, and names three jobs for it. One is root-cause analysis, which means finding out why the incident happened. Another is evidence gathering. The third is remediation planning, or deciding how the problem should be fixed. It is the part of the plugin to use when a production incident needs deeper investigation than the first brief provides.